**Comparing three skills in the Valuation Reviewer plugin**

Valuation Reviewer, a plugin in the Claude marketplace, bundles a component named valuation-reviewer with four skills: ic-memo, portfolio-monitoring, returns-analysis and xlsx-author. Three of those skills are compared here by purpose and by what they produce.

| Skill | Purpose | Output |
|---|---|---|
| ic-memo | Private equity (PE) deal approval | A structured investment committee memo |
| portfolio-monitoring | Tracking portfolio company performance against plan | Summary dashboards |
| xlsx-author | Managed-agent sessions with no open Office app | A .xlsx file on disk |

The ic-memo and portfolio-monitoring skills differ in their raw material. For ic-memo, the inputs are due diligence findings, financial analysis and deal terms, which it synthesizes into a professional document ready for an investment committee (IC). For portfolio-monitoring, the inputs are monthly or quarterly financial packages in Excel or PDF format. From those packages it extracts KPIs (key performance indicators) and flags variances to budget before producing its dashboards.

Their subjects differ as well. A memo from ic-memo concerns a deal seeking approval, while portfolio-monitoring tracks and analyzes how portfolio companies are performing relative to plan.

The xlsx-author skill is defined by its method. Rather than driving a live Excel workbook, it works headless and produces the .xlsx file directly on disk, which suits a managed-agent session where no Office app is open.